A spreadsheet copilot has a "think harder" button that hands a session from Claude Sonnet 5.6 to Claude Fable 5.2. Nothing fails, yet the response's `input_transformations` field, which lists thinking blocks the API dropped or let through, shows the earlier reasoning was dropped.

This is preserved thinking at work: a model reads only some other models' thinking blocks, the reasoning an app sends back from previous turns. Blocks from Claude Sonnet 5.6 are read only by Claude Sonnet 5.6 and Claude Opus 5.6. Blocks from Claude Opus 5.6 are narrower still, read by Claude Opus 5.6 alone. Moving from either model to a Claude Fable or Claude Mythos model drops the reasoning for that request.

Pointing the button at Claude Opus 5.6 carries the Sonnet 5.6 reasoning forward. On a return to Claude Sonnet 5.6, its own blocks are read again, but the Opus 5.6 blocks are not.